**Comparison: Vega's Claude-powered platform and legacy approaches**

A security information and event management (SIEM) platform works on the security data ingested into it. Anthropic's case study on Vega says that ingesting everything a large enterprise produces is often too complex and cost-prohibitive. Teams typically take in only the share they can afford, which leaves the rest as a blind spot. In the view of Eli Rozen, Vega's Co-founder and CTO, AI agents can be no more effective than the data they can access allows, and most security architectures are too fragmented or too slow to support agentic cyber defense at scale.

The case study reports these comparisons for Vega's platform:

| Measure | Point of comparison | With Vega |
|---|---|---|
| Investigation speed | Legacy SIEMs | Up to 44 times faster |
| Data cost | Legacy SIEM ingestion | Up to 82% less |
| Mean time to triage at one Fortune 500 insurer | 25 minutes | Under 3 minutes |
| Scan of more than 1 billion CloudTrail logs spanning 17 AWS regions | 30-minute manual baseline | 41 seconds |

Across production deployments, customers also reclaimed roughly 67% of analyst time.

Two customer accounts in the case study bear directly on the contrast with older tools. At a leading cybersecurity company, Vega uncovered a live malware infection that signature-based tools had missed entirely. An investment banking firm ran a proof of value and then decided to replace its legacy SIEM with Vega's platform.

A third account concerns risks specific to AI agents, such as prompt-based privilege escalation and unauthorized MCP installations. A Fortune 500 technology manufacturer brought Vega in to monitor a large-scale Claude Code deployment for such risks.